**Q:** We're moving Claude Desktop off our cloud provider to Claude Enterprise, and I heard memory notes can be copied over exactly as written. Where's the admin switch, and do users get a consent screen?

**A:** Anthropic turns on word-for-word memory migration separately for each organization, and your Anthropic account team can tell you whether it's on for yours. The copy from Claude (third-party), the app on your cloud provider, runs only on computers where `importThirdPartyHistoryIntoOrgUUID` is deployed. Deploying that key is your organization's only approval, so there is no further confirmation step on your side. Users get no consent screen either, because Claude doesn't ask them first.